Users of a language-practice chat app often wander off for lunch and return to the conversation later. The developer recently switched to having the Messages API hold the conversation server-side, and she wonders whether she can drop her own history table.

She is using message threads, a beta feature enabled by the `message-threads-2026-08-12` header, in which the API stores the conversation and later requests carry only new messages. Threads are short-lived. One expires 5 minutes after its last request, and it is deleted no more than 1 hour after its last use. A learner back from a 40-minute break will find the thread expired, so the app still needs its own copy of the history.

Platform matters too. Message threads are available on the Claude API, Claude Platform on AWS, Claude Models on Google Cloud (Anthropic managed) and Claude in Microsoft Foundry.